Adam Ward's Claude Code sales digest was first piloted at Anthropic with one sales team that agreed to be the test group. Ward said that sending to 10 people felt less daunting in case errors came up, and the group was committed to providing feedback. By the end of the first week, the digest's prompt held nine content rules, each traced to a piece of feedback from a seller or a manager.